Staff at a furniture manufacturer have begun creating their own small apps with Claude: a shift planner, a parts tracker, a delivery calendar. The IT manager is pleased but asks how each one can be placed behind the company's usual sign-in without setting it up app by app. Vercel Passport is Vercel's answer. According to Vercel's Claude Marketplace listing, Passport "automatically gates every app behind your IdP", where IdP means identity provider, the organization's system for signing people in. The words "automatically" and "every app" speak to the manager's question, because the gate is described as applying across all the apps. Vercel lists Passport under governing and securing apps created with Claude, together with Vercel Connect.